**Q: Our Claude API system prompt is huge. If I cut it in half, my cost per task drops roughly in half too, right?**

Not necessarily. The technique you are reaching for is progressive disclosure: you send Claude only what the task needs and let it fetch the rest, for example through tools. That does reduce the input tokens in the prompt prefix, the stable front part of each request. But a smaller prefix is not automatically a cheaper task, because the model may spend discovery turns fetching material that it previously read inline. The unit to watch is cost per completed task. Validate each change against an eval, meaning a set of representative tasks that you score for quality, and keep it only if cost and accuracy hold up together.